**We want a short animated demo of our checkout for a teammate. Can Claude Code capture that, and is there anything to watch for?**

Claude Code can record it when connected to the browser through the Claude in Chrome extension, for example in a session started with `claude --chrome`. Describe where the recording begins and ends:

```text
Record a GIF showing how to complete the checkout flow, from adding
an item to the cart through to the confirmation page.
```

Claude records the sequence of interactions and saves it as a GIF file you can share. The thing to watch is what appears on screen: on logged-in pages, the recording can contain account details. Review the GIF before you send it to anyone outside your team.